**Q: My prompt is huge and Claude returns six separate JSON dictionaries in one reply. Finding the first and last brace no longer works. What do experienced people do?**

Tell Claude to put each JSON item inside tags you specify, then pull them out with a regex. The Claude Cookbook "JSON mode" recipe asks for one dictionary in `<athlete_sports>` tags and every additional dictionary in its own `<athlete_name>` tags. With the reply text in `message`, its Python extraction is:

```python
import json
import re

def extract_between_tags(tag: str, string: str, strip: bool = False) -> list[str]:
    ext_list = re.findall(f"<{tag}>(.+?)</{tag}>", string, re.DOTALL)
    if strip:
        ext_list = [e.strip() for e in ext_list]
    return ext_list

athlete_sports_dict = json.loads(extract_between_tags("athlete_sports", message)[0])
athlete_name_dicts = [json.loads(d) for d in extract_between_tags("athlete_name", message)]
```

Tagging works on every Claude model. Omit the recipe's trailing assistant message on current models, since only legacy Claude Haiku 4.5 accepts prefill.